A past deck shared with Claude acts as a style reference for a new presentation. If an earlier proposal, such as a PPTX file of past proposal slides, already has the desired look, the user should give it to Claude along with the request. Showing Claude the style works better than describing it in words.